`Marketplace name "<name>" is reserved in Claude Desktop` is a warning from `claude plugin validate`, the Claude Code command that checks plugin and marketplace manifests. It applies to three names: `org`, `org-provisioned`, and `unknown`. Claude Desktop's managed marketplace sync rejects them in any casing, so switching letters to uppercase doesn't help. The marketplace needs a different name.